Once a month, when somebody remembers, a developer at a pet-grooming appointment service checks by hand that the company's Access Transparency records on Claude Platform are intact. The team wants to automate it and needs to pick a command and an interval.

The command meant for a scheduler is `run` in `axt-verify`, Anthropic's verifier for the Access Transparency transparency log, which is in beta. It takes the organization UUID from the Claude Console and a path for the state file, where each run saves its checkpoint and progress for the next:

```bash
export ANTHROPIC_COMPLIANCE_ACCESS_KEY="<your Compliance Access Key>"
axt-verify --org <org UUID> \
  --state /var/lib/axt-verify/<org UUID>.state \
  run
```

A monthly cadence is too slow. `run` should execute at least daily, and hourly is a reasonable choice. The team keeps the same `--state` path from one run to the next.